# Support reply: message threads on a Claude API organization with ZDR

**Question received:** Our organization has zero data retention (ZDR). We added `thread` to our `/v1/messages` calls, and some now fail. We understood that threads are never written to disk, so why are they a problem?

**Reply:**

Message threads are indeed never written to durable storage. A thread's contents, meaning the conversation, the system prompt and the tools, are held in memory, encrypted under a server-managed key, and deleted no more than 1 hour after the thread's last use. Threads are nevertheless rated as not eligible for ZDR, whether Legacy ZDR or Enterprise Frontier Safeguards (EFS) ZDR (in beta), and they are not eligible for HIPAA readiness either.

Check the error code on the failures. Under both forms of ZDR, the Claude API blocks some requests that include `thread` and returns a `400` error named `thread_unsupported_request`. To get past it, drop `thread` and send the full conversation in the request. Only some such requests are blocked, so a success does not make a thread ZDR eligible.

Your other workloads keep their standing. Using threads does not affect your use of other ZDR-eligible features.

Async tools (the wait tool, or tool results with `status: "running"`) deserve a second look if you use them. With no thread, they add no storage of their own and are ZDR eligible. On a thread, the thread's retention applies to the whole conversation, and that includes calls that are still running. Async tools are not HIPAA eligible, with or without a thread.